**Q: Which Claude model lets me combine manual extended thinking with `tool_choice` set to `any`? Happy to switch to whichever one works.**

None does, so switching won't help. With manual extended thinking, which you turn on with `thinking: {"type": "enabled"}`, a tool call can't be forced on any Claude model. Only the `auto` and `none` types are supported. Use `auto`, which lets Claude decide, and say in the prompt when the tool should be used.

Adaptive thinking (`thinking: {"type": "adaptive"}`) does accept forced tool use, except on Claude Fable 5.2 and 5.1, Mythos 5.2 and 5.1, Opus 5.6 and 5.5, and Sonnet 5.6 and 5.5. Where it's accepted, a forced call skips thinking: the response begins with the tool call and has no `thinking` block.